**What should a normal run of the orchestration mode example look like? I'd like to know whether mine is behaving.**

With the mode on in the Python example for the Claude API, expect `claude-opus-5-6` to move through three stages on a substantive request. First it scouts the task itself with a few bash commands. Next it calls the Workflow tool, the example's custom tool that runs subtasks as parallel subagents, without you asking for it. Finally it combines the subagent reports into one answer.

The unprompted Workflow call is intended. The tool's description grants standing consent, meaning that while the mode is on the model should author and run a workflow for every substantive task without asking first.